**Decision guide: should Claude report this incident as stale?**

The `ONCALL.md` policy template in Anthropic's On-Call Kit gives incidents four states. `active` and `stale` are open. `mitigated` (fix in, still watching) and `resolved` (done) are closed and are kept distinct from each other. Stale means that an incident looks abandoned, either fixed but never closed or genuinely dropped. It warns that nobody is watching and closes nothing. Silence alone never earns the label, so the policy has Claude work through these questions.

**Has the record or thread been quiet long enough?** The team sets the period, and the template's placeholder is 24h. A person asking "any update?" has posed a question and supplied no update, so the quiet clock keeps running.

**Did the alert channels name the incident in the last hour?** If they did, it is not stale.

**Can the available checks see the actual symptom?** If they can't, Claude should not call it stale. A healthy proxy vouches only for the path it measures: "checkouts are flowing" proves the checkout path and leaves the rest of the payment provider unproven.

**Is that symptom absent from current data, in a run or window that completed?** An unfinished run does not count, since "not failing yet" differs from "passing".

**Is the only other input an ambiguous status?** "Mitigated?" with a question mark, "duplicate of INC-…" and an unparseable status line all leave the report unchanged. The template titles this rule "No verdict is a verdict": absent evidence never moves state.

When the quiet, alert and symptom conditions all hold, the "looks stale" nudge goes out with one line of evidence, such as "thread quiet 26h; merges flowing; no related alerts".